**Letting Claude continue while a slow tool runs**

When a tool takes a long time, your application doesn't have to hold its answer until the work finishes. Reply at once with a `tool_result` block that has `status` set to `"running"`, and deliver the actual result later. Add the wait tool to `tools` too, so that Claude can call it once nothing remains to do or say before a result comes in. This pattern is called async tools. It arrived on the Messages API on December 9, 2026, for the platforms and models that support it.